Structure & Identity is the first decision in a Claude Enterprise deployment, and it involves choosing a group structure. It is also the decision that requires the most work to change later. Six prerequisites should be checked before making it. Four are must-dos: three of them block group setup outright, and one is insurance against the admin team locking itself out. The remaining two prerequisites can run in parallel.